**When an agent is paused again, or a non-administrator can't unpause it**

If an agent on a self-hosted Claude Managed Agents server goes back into a pause after being released, a later risk detection check may be responsible. Pauses that risk detection applies automatically can be lifted by administrators alone. An administrator who works in the server's console should look for the word **Resume**, which is the console's name for unpausing.